**A refusal doesn't mean the meter stopped**

Seeing a refusal or an error end the agent's turn, you might assume that time-based cost has ended with it. That assumption fails for a Claude Managed Agents (beta) session created with async tools, where tool calls come from scripts that the agent wrote. Any of those scripts that remain open and working keep adding time, and time can be added even during a period when the server holds them paused. That time is counted as session runtime.